**Running your own code around tool calls**

An engineer on a data team wants her agent to run a little of her own code around each tool call and each permission decision. So far she has been searching the printed output for tool names. Hooks in the TypeScript Agent SDK are the better fit: a hook is a callback tied to an event, and the `HookEvent` type lists the available events.

Six `HookEvent` values concern tools and permissions:

- `PreToolUse`
- `PostToolUse`
- `PostToolUseFailure`
- `PostToolBatch`
- `PermissionRequest`
- `PermissionDenied`

Each event has its own input type. `PostToolUse` delivers a `tool_response`, `PostToolUseFailure` delivers an `error` string, and `PermissionDenied` delivers a `reason`. `PostToolBatch` fires once after every tool call in a batch has resolved, before the next model request, which suits code that she wants to run once per batch.